Better work-life balance for employees sat at one end of the benefits that property managers saw after Claude freed up time spent on communications, and teams finishing more important tasks sat at the other. Calling this "the full range of benefits" in an Anthropic case study was Teddy Ho, Principal Product Manager at the real estate software company AppFolio.